Mercury is a plugin listed in the Claude marketplace. It connects a user's Mercury account to Claude, after which the user can understand and analyze their finances, organize and categorize transactions, and set up payments and transfers for approval in Mercury. The listing describes this as a way to "move money right from where you're already working." Its published tool list includes getAccounts, listTransactions, requestSendMoney and requestTransferMoney.